A contractor maintains a screen-operating agent that he built for a museum's ticketing desk while the underlying tool was still in beta. He hears that a newer release is out and has two worries: whether his working setup will stop, and whether moving over is as simple as swapping a name.

Anthropic's changelog on claude.com answers both. When the computer use tool became generally available as `computer_toolset_20260801`, the earlier beta versions remained available for existing integrations, so the announcement did not force his agent to move. The upgrade is more than a renaming, however. Anthropic warns that upgrading changes the request shape and tool handling. Before he adopts `computer_toolset_20260801`, the contractor should plan to revise both the code that builds his requests and the code that handles the tool.